In the Zoom plugin's Swift example for joining a Zoom Video SDK session on iOS, the join call receives a token alongside the session name and user name:

```swift
try videoSDK.joinSession(
  sessionName: sessionName,
  userName: userName,
  token: token
)
```

That `token` value is obtained at the very start of the function, ahead of SDK initialization and everything else. The example, titled iOS Session Join Pattern, gets it from a token client by awaiting `fetchVideoToken`:

```swift
let token = try await tokenClient.fetchVideoToken(sessionName: sessionName, userName: userName)
```